**When a PowerShell deletion target fits more than one case**

Suppose you start Claude Code inside a folder under your home directory, and Claude tries to delete the home directory recursively from the PowerShell tool. That target is both a system path and a parent of the working directory. The command is denied outright in every permission mode, because Claude Code stops at the first case that matches and system paths come first. Wildcard targets are tested second, and recursive removal of the working directory or a parent is tested last. This first-match ordering is how Claude Code checks the PowerShell command `Remove-Item`.